`claude-haiku-4-5@20251001` identifies Claude Haiku 4.5 on Claude Models on Google Cloud (Google managed). For Claude models before the 4.6 generation, that offering sets off the snapshot date with `@`:

```text
claude-{name}-{major}-{minor}@{YYYYMMDD}
```

Claude Models on Google Cloud (Anthropic managed) does not use the `@` separator. Its format for these models matches the Claude API, where a hyphen comes before the date, as in `claude-haiku-4-5-20251001`.